Adding or removing virtual background files on a Zoom account goes through one path, `/accounts/{accountId}/settings/virtual_backgrounds`. Uploading uses the `POST` method, while deleting uses `DELETE`. The endpoint inventory for the Zoom Accounts API in the partner-built Zoom plugin for Claude (`references/accounts.md`) lists these under the Accounts tag, naming the upload operation `uploadVB` and the delete operation `delVB`.